**What permission the Entra app needs for keyless Foundry sign-in**

When an admin registers a Microsoft Entra app so that Claude Office add-in users can reach Foundry with their own identities and no `azure_api_key`, a self-exposed API is not what the flow calls for. The scope requested in this mode, `https://cognitiveservices.azure.com/.default`, points at Azure's Cognitive Services resource and not at an API the organization publishes. The registration therefore needs the delegated permission from Azure Cognitive Services named `user_impersonation`.